A two-person team running a neighborhood classifieds app is deleting scam listings by hand every evening. They priced two fixes: hiring reviewers, or contracting someone to train and host a custom classifier. Neither fits their budget or their launch date.

Content moderation with Claude, a large language model (LLM), is a third option. Traditional machine learning (ML) methods demand significant engineering resources, ML expertise and infrastructure spending, and human moderation systems cost even more than that. With Claude, a sophisticated moderation system can be operational in significantly less time and at a much lower cost.

The team's first job is to collect sample listings that should be flagged and sample listings that should pass, including hard edge cases. Reviewing those samples gives them a well-defined list of moderation categories, and they then write a prompt that defines their moderation needs for Claude.